A `memory_store` resource attaches a memory store to the agent sessions created from a Managed Agents deployment. In the `resources` array of the beta Claude API's `POST /v1/deployments` request, it names the store with `memory_store_id`, an ID that begins with `memstore_`. The store must belong to the caller's organization and workspace. The optional `access` field defaults to `read_write`, and setting it to `read_only` mounts the store as a read-only filesystem.

```json
{
  "type": "memory_store",
  "memory_store_id": "memstore_example1",
  "access": "read_only"
}
```